**Isolating subagents for large batched changes in Claude Code**

Large changes split into batches benefit especially from Claude Code subagents that each work in an isolated worktree. Turning this on takes one line in the agent's frontmatter, the block between the `---` markers of its definition file. In the example below, the agent `worktree-worker` uses `model: haiku`, and the line that provides the isolation is `isolation: worktree`.

```
# .claude/agents/worktree-worker.md
---
name: worktree-worker
model: haiku
isolation: worktree
---
```